A computer science graduate about to start an internship wonders how soon a newcomer can ship real code, and what engineers will spend their days on as AI tools improve.

Francesco Signoretti, Engineering Lead on HubSpot's Developer Experience AI team, spoke to both points in HubSpot's Claude case study. On newcomers, he said: "An intern recently joined my team and they've shipped updates to production much quicker compared to when I joined HubSpot four years ago." On his own work, he said: "Claude Code has helped me become a better engineer." As AI continues to evolve, he expects his role to become more and more creative, with a lot of time unlocked for system design and for understanding the ideal user workflow that his team wants to develop.